The review-flag category in Anthropic's claude-for-legal written-consent skill marks major one-off actions where outside counsel is prudent. It covers M&A transactions (acquisition, merger, asset purchase, investment), a new financing round or debt facility, equity issuance to a new investor, and a change-of-control provision or trigger. Also included are approval of an agreement that itself requires board approval under the company's charter or stockholder agreements; dissolution, winding down or bankruptcy filing; material real estate transactions; and any action that will appear as a board approval exhibit in a future financing or M&A data room.